Self-review season has arrived at the design agency where Olu maintains client websites. He wants a summary of his AI-assisted coding, but he would like to read it himself first and decide later whether to hand it to anyone. He wonders where such a summary would end up once it is generated.

For the Receipts plugin, which creates a personal Claude Code impact report, the marketplace listing gives a direct answer: the finished report is saved to the user's home directory, stays on the user's machine and is published nowhere. Olu would find it in his home directory and could read it before his review. The listing also states that a small aggregate summary, made up of counts and project names, is sent in order to write the report, while the report itself remains local.